**What does `None` for EFS status mean in Python?**

*Building a dashboard with the Python SDK. Some user profiles give `None` for `programs.efs`. What label should I show?*

Show something neutral, such as "no status". `programs.efs` is the customer's Enterprise Frontier Safeguards (EFS) status on their user profile. It is empty if your organization isn't set up for programs or if the customer isn't marked as eligible. The empty value doesn't say whether Anthropic declined the user profile. For a marked user profile, a decline normally reads `rejected`.

The empty value varies by language: `null` in general, `None` in Python and Rust, `nil` in Ruby, and `Optional.empty()` in Java. In C# and Go, the field is named `Programs.Efs`.